**I'm new to this. What should I expect to see when creating an RBAC Group succeeds?**

You get HTTP status 200 and a JSON description of the group. For the Claude API's beta endpoint `POST /v1/organizations/rbac_groups` (Claude Enterprise organizations only), the example success response has seven fields: `id`, `created_at`, `name`, `role_ids`, `source_type`, `type` and `updated_at`. The `type` field is `"rbac_group"`.

```json
{
  "id": "rbac_group_012rppKaSVsmTo6NqRDXQXNF",
  "created_at": "2024-10-30T23:58:27.427722Z",
  "name": "Engineering",
  "role_ids": [
    "rbac_role_016J8xVtKpDq3Wy9ZmN2hR4s"
  ],
  "source_type": "direct",
  "type": "rbac_group",
  "updated_at": "2024-10-30T23:58:27.427722Z"
}
```